A developer reading the TypeScript schema of MCP (Model Context Protocol) can tell from an item's comment that a Roots, Sampling or Logging item is on its way out and how long it will last:

```typescript
/**
 * Present if the client supports listing roots.
 *
 * @deprecated Deprecated as of this specification version. Will be included
 * in all versions released within one year, then may be removed.
 */
roots?: {
  listChanged?: boolean;
};
```

That short explanation follows a JSDoc `@deprecated` tag, which SEP-2577 (Final, created 2026-04-14) says every deprecated item SHOULD carry. The example above is the client capability for listing roots.